**Troubleshooting: a session did not start at the listed time**

*What you see.* A Claude Managed Agents scheduled deployment (beta) started its session some minutes off the timestamp that the API reported. It was created with the Python SDK, using an existing `client`, `agent`, and `environment`:

```python
deployment = client.beta.deployments.create(
    name="Weekly compliance scan",
    agent=agent.id,
    environment_id=environment.id,
    initial_events=[
        {
            "type": "user.message",
            "content": [{"type": "text", "text": "Run the weekly compliance scan."}],
        },
    ],
    schedule={
        "type": "cron",
        "expression": "0 20 * * 5",
        "timezone": "America/New_York",
    },
)
```

*First check: is the schedule right?* The create response returns the deployment object, and its `upcoming_runs_at` list exists for this purpose:

```json
{
  "id": "depl_01xyz",
  "status": "active",
  "paused_reason": null,
  "schedule": {
    "type": "cron",
    "expression": "0 20 * * 5",
    "timezone": "America/New_York",
    "last_run_at": null,
    "upcoming_runs_at": [
      "2026-05-09T00:00:00Z",
      "2026-05-16T00:00:00Z",
      "2026-05-23T00:00:00Z"
    ]
  }
}
```

The first entry, midnight UTC on May 9, 2026, is 8:00 PM on Friday, May 8, in New York. The expression and timezone are therefore correct.

*Second check: how large is the gap?* The listed timestamps mirror the configured schedule exactly, but real execution is jittered in order to distribute load. Jitter can be as much as 15 percent of the interval between runs, with a minimum of 5 seconds and a maximum of 9 minutes. Fifteen percent of a week is far more than 9 minutes, so the maximum governs this deployment.

*Conclusion.* For a weekly schedule, an offset within 9 minutes of the listed time is expected behavior, and the cron expression needs no change.